**One of our help pages keeps growing because we add every related problem to it. One comprehensive page is better for customers than several small ones, isn't it?**

The /kb-article skill takes the opposite view. That skill, from the customer-support plugin in Anthropic's knowledge-work-plugins repository, says in its knowledge base writing best practices to keep articles focused: "one problem, one solution." If an article is growing too long, the advice is to split it. Its guidance on updating versus creating articles is consistent with this, listing an existing article that covers too many topics and should be split as a reason to create a new one. By that standard, your page would become several articles, each covering a single problem and its solution.